A Developer API key on Claude Platform works with the APIs that call Claude, including Messages, Files and Managed Agents. Its counterpart, the Admin API key, works with the APIs that manage an organization and report on it, among them the Admin API and the Compliance API. These are the platform's two kinds of API key, and each takes its name from its main job. An Admin API key has no ability to call Claude, which rules it out for sending messages.